Diego, a freelance translator, pays for Claude Pro. A friend who builds software on the Claude API told him that "the data processing paperwork is included when you accept the terms," and Diego assumes that the same sentence describes his own subscription.

His friend was describing the rule for commercial products. Anthropic's guidance that the Data Processing Addendum (DPA) is incorporated into the Commercial Terms of Service, and accepted along with them, is about offerings such as Claude for Work and the Claude API. Claude Pro and Claude Free are consumer products, and Anthropic covers them in separate guidance, which the Claude Help Center article on the DPA links to.

Diego should read that consumer guidance for his plan. His friend's statement also has a limit: access through a third-party platform is governed by that platform's terms of service.